Repricing every prompt at the rates for prompts up to 100,000 tokens turns a $0.00605 USD request into a $0.00206 USD one, and shrinks the advantage of summarizing at 90,000 tokens to 12%. Those figures come from Claude Haiku 5.5 sessions that Anthropic ran on the Messages API on October 21, 2026, averaged from the request following the first summary through the last one. The measured costs at 90,000 and 50,000 tokens were $0.00181 USD and $0.00166 USD. The $0.00605 USD figure belongs to the default 150,000-token trigger of compaction at a token threshold.